# Worked example: moving a Claude Tag resource to a new Slack channel

A team manages Claude Tag (beta, Claude Enterprise organizations only) with Anthropic's Terraform provider. Its support conversations are moving to a new Slack channel, and it wants the existing `anthropic_beta_claude_tag_slack_channel` resource to point there. Claude is on in the old channel and should be on in the new one.

The `slack` argument holds Slack's workspace and channel IDs, and editing it replaces the resource. The old channel is removed from Claude Tag for good. If the new channel is already set up, the apply acts as a first apply and clears the settings that the block leaves out.

**Before starting,** the team opens the old channel in claude.ai to look for configuration that Terraform doesn't display, such as the plugin list. None of it carries over, and neither do sessions or memory. The team also exports any transcripts it must keep; these identify the channel by its agent ID.

**Apply one** turns off `deletion_protection`, the argument that makes destroying plans fail, and turns Claude off. The team's other settings stay in the block.

```hcl
deletion_protection = false
settings = {
  enabled = false
  # other declared settings unchanged
}
```

**Apply two** puts the new channel's IDs in `slack`. It has to follow the first, because the provider reads protection from state and one apply can't both disable it and remove a channel.

**Apply three** restores protection and turns Claude on:

```hcl
deletion_protection = true
settings = {
  enabled = true
  # other declared settings unchanged
}
```

Between the second and third applies, Claude is off in the new channel, since the block still carries `enabled = false`.